**Finding the human behind a flagged prompt**

To learn which person wrote the prompt in a Safety Case's flagged message, look up the message ID in logs that you keep yourself. Anthropic's record is narrower: one sender at most per message, or none, shown as `null`. On Claude Platform, a sender of type `user_actor` points to an account, which isn't the same as the author. The beta Safety Cases API returns this record in the `actor` field of each message read.